**Getting early access to a Claude API feature**

A developer who wants an experimental feature or a new model capability before it joins the standard Claude API has to opt in on the request. Opting in means sending the feature's beta name, copied exactly as that feature's documentation states it. Raw HTTP callers place this name in a beta header called `anthropic-beta`, and SDK users pass it through the parameter `betas`.